# How to ask your Claude org Owner to provision Claude Tag for the On-Call Kit

Anthropic's On-Call Kit (anthropics/oncall-kit) needs Claude Tag, the @Claude app in Slack channels, and supplies a fill-in-the-blanks request in TAG-SETUP.md.

1. **Find an Owner.** Setup happens at claude.ai/admin-settings/claude-tag. An Admin in the Claude organization can look at it, but only an Owner can finish it.

2. **Name your tools.** The kit needs a metrics source, a log store and a code host attached to the access bundle, which is the set of service-account credentials that Claude Tag uses. A pager is optional. The template words the request this way:

> Create/extend an access bundle scoped to **#{{on-call channel}}** with **read-only** connections to: {{metrics tool}}, {{log tool}}, {{GitHub org/repo}}, and {{pager tool}} (read incidents only — no paging permission yet).

3. **Ask for the repo to be included.** Claude reads the kit's playbooks from it.

4. **Give a spend limit.** Fill in `{{amount}}`. For teams without a number, the template says a few hundred dollars is a common ceiling for a pilot month, and that the pilot itself measures the real figure.

5. **Keep the closing paragraph.** It opens with "Nothing will act autonomously" and tells the Owner that the kit is propose-only and read-only. Paging remains off until a two-week shadow period has ended. In that period humans handle on-call as they normally do, Claude only posts drafts to a review channel, and the team reviews the period with the Owner.